A chat bot that answers questions about a board game's rules crashes as soon as its developer turns on reasoning. The failing Python line takes the first item of the Claude API response and asks for its text. That worked while the answer came first. A response that includes thinking starts with a `thinking` block, so `content[0]` has no `text` field. Moving to the second position is no safer, because some responses have no thinking block at all. The reliable approach picks blocks by `type` and reads the answer from the `text` blocks:

```python
answer = "".join(
    block.text for block in response.content if block.type == "text"
)
```

This code works whether or not a `thinking` block leads the response.